Versori Skills is a plugin made by Versori and listed in the Claude marketplace on claude.com. It provides skills for building data integrations, and those skills work with two things: the Versori platform and the versori-run SDK (software development kit). The listing names Versori as the maker and opens its description with the words "Skills for building data integrations using the Versori platform and versori-run SDK."